`ant`, Anthropic's CLI for Claude Platform, can be installed on a Windows machine inside Windows Subsystem for Linux (WSL). The curl command does the job there:

```bash
curl -fsSL https://platform.claude.com/install/ant.sh | sh
```

One condition follows. If you sign in with the CLI inside WSL, run your code inside WSL too, so that the code finds your sign-in.